**I started a job with `claude --bg` and want to get back to that conversation. Is `/resume` only for normal interactive sessions?**

It handles background sessions too. Claude Code 2.1.144 (May 19, 2026) added `/resume` support for them: sessions started with `claude --bg`, or from agent view, appeared in the list alongside interactive sessions. You can spot them by the `bg` marker.

A related change in the same release affected which model a resumed session runs on. Resumed sessions kept the model they had been using, instead of picking up a `/model` choice made in a different session. Switching models in one session therefore no longer changed the model of a session you resumed later.